Claude Design works inside Claude and offers three starting points for a design: any chat, Claude Code, or the Artifacts page. New designs open on a full canvas. Anthropic described this arrangement in the Claude changelog on December 14, 2026, when it announced that Claude Design had been built into Claude and that its separate site was closed.